**Some Claude models require 30-day data retention, and our customers want those models. What can a platform like ours do about where the safety data is kept?**

Look at offering Enterprise Frontier Safeguards (EFS) to your customers. Serving customers who want models that require 30-day data retention is one of the cases it's meant for. Under EFS, your eligible customers use supported Claude models, and their safety data sits in a bucket held by either you or the customer.

Three conditions apply. The feature is in beta. Your company needs Anthropic's approval to offer it, which you ask about through your Anthropic account team, or the Anthropic sales team if you have none. It also extends to eligible customers and supported models only.